Current contributors to the Model Context Protocol (MCP) do not lose access or standing because the project adopted a formal ladder of roles. The ladder adds new processes without changing the structures already in place. That backward-compatibility commitment is stated in SEP-2148, the MCP Contributor Ladder, a Process SEP created on 2026-01-15 that has since reached Final status.